**Q: I want to set acceptance thresholds for automated tuning. What thresholds did Anthropic's own searches use?**

Both of Anthropic's tau2-bench retail searches with the Claude API skill's `hillclimb` command (September 6, 2026) judged changes against gates, scored on 57 held-out tasks.

The first began at 76.0% on Claude Opus 5 and put its pass-rate floor 2 points lower, at 74.0%. For verdicts it rounded that up to 43 of 57 tasks (75.4%). It also had a 2-task adoption gate: one prompt edit predicted to gain 0.5 tasks fell under it and was never run.

The second began at 79.5% on Claude Sonnet 5, with a floor of 45 of 57 (78.9%) and a cost gate that required 15% savings.